One chat window serves everything for a food truck owner: menu puns, a Spanish version of the "Cash only" sign, weekly sales breakdowns, and a simulation of the lunchtime queue. The developer fears that giving Claude a sandbox will turn even the puns into scripting jobs.

It won't. The Claude API's code execution tool lets Claude run commands and work with files, and Claude uses it when a request benefits from computation or file handling. On supported models such as `claude-opus-5-6`, data analysis, file parsing, visualization, algorithm execution and simulation lead Claude to run code. That covers the sales breakdown and the queue model. Factual, conversational or creative requests and simple translations are answered directly, which takes care of the puns and the sign.

The developer can therefore send `tools=[{"type": "code_execution_20250825", "name": "code_execution"}]` with every message, with no sorting of requests beforehand.